**Turning a Python function into an MCP resource**

To expose a function's return value as data that Model Context Protocol (MCP) clients can read, give the function a URI and a MIME type. In the MCP Python SDK, both go into a decorator placed above the function, `@mcp.resource()`. No separate decorator is needed for URIs with parameters: a static URI makes a direct resource and a URI with a placeholder makes a templated one.

```python
@mcp.resource("docs://documents", mime_type="application/json")
def list_docs() -> list[str]:
    ...

@mcp.resource("docs://documents/{doc_id}", mime_type="text/plain")
def fetch_doc(doc_id: str) -> str:
    ...
```